The Claude Tag admin page at `claude.ai/admin-settings/claude-tag` is where Claude Tag, Claude working in a team's Slack channels on Team and Enterprise plans, is changed after launch. Organization-wide settings such as **Enable Claude Tag in Slack**, **Direct messages**, and **Model** sit at the top. Below them, a section called **Claude's access** holds what Claude can reach, divided into five tabs: **Bundles**, **Claude's connectors**, **Personal connectors**, **Skills and plugins**, and **Channels**.